**Agreeing on the approach before a big migration**

Samuel has to migrate a large service. He doesn't want to hand it off with a one-line prompt, and he doesn't want to watch it run all day either.

Claude Code suits a split: plan locally, then execute in a cloud session. He starts in plan mode, where Claude reads files, runs commands to explore, and proposes a plan before starting the work:

```bash
claude --permission-mode plan
```

Once he is satisfied, he saves the plan to the repo, commits, and pushes. The push matters because the cloud VM clones the repository's GitHub remote and needs the plan file to be there. Then he starts a cloud session for autonomous execution:

```bash
claude --cloud "Execute the migration plan in docs/migration-plan.md"
```

The task runs in the cloud while Samuel keeps working locally.